A city transit agency's detour-notice assistant lives on Google Cloud. It reasons through rerouting options first, then produces short signage text with less effort in the same conversation. The platform team is weighing the Anthropic managed offering against the Google managed one and worries that one of them drops this ability.

Neither does. Per-message effort, which sets a new effort level through an empty `system` message while the top-level value stays unchanged, has identical support on Claude Models on Google Cloud (Anthropic managed) and Claude Models on Google Cloud (Google managed). Both offer it in beta through the Messages API, with the `mid-conversation-output-config-2026-07-01` header, on the same ten models as the Claude API: Claude Fable 5.2, Mythos 5.2, Fable 5.1, Mythos 5.1, Opus 5.6, Opus 5.5, Opus 5, Sonnet 5.6, Sonnet 5.5 and Haiku 5.5. The agency can decide between the two on other grounds.